**`NotFoundError`, `RateLimitError`, `APIStatusError`, `APIConnectionError` in Python**

These four classes from the Anthropic Python SDK form a standard handler around a Claude API message request. The first catches a 404, for example a bad model ID. The second catches a 429, where code backs off and retries unless a spend cap caused it. The third takes any other non-2xx HTTP response and exposes `status_code` and `message`. The fourth covers a network failure that happens before a response arrives.

```python
try:
    msg = client.messages.create(...)
except anthropic.NotFoundError as e:
    ...
except anthropic.RateLimitError as e:
    ...
except anthropic.APIStatusError as e:
    print(e.status_code, e.message)
except anthropic.APIConnectionError as e:
    ...
```